**Code review: explicit fallback models on a Sonnet request**

A pull request for a C# service on the Claude API adds server-side refusal fallback, the beta feature that lets another model serve a declined request. The service uses the Anthropic C# SDK, calls `client.Beta.Messages`, and targets `claude-sonnet-5-6`. The submitted request properties were:

```csharp
Model = "claude-sonnet-5-6",
Fallbacks = [new("claude-opus-4-8")],
```

**Comment 1: this line won't build.** On the request, the array form can't be a bare collection expression. It must be wrapped, as in `Fallbacks = new([new("claude-opus-4-8")])`.

**Comment 2: the named model isn't allowed here.** For `claude-sonnet-5-6`, the array may contain only `claude-sonnet-5-5` and `claude-sonnet-5`. Should the service switch to `claude-sonnet-5-5`, the only permitted entry would be `claude-sonnet-5`.

**Comment 3: the beta is missing.** The array form takes `server-side-fallback-2026-07-01`, the same beta as the `"default"` form.

The revised properties:

```csharp
Model = "claude-sonnet-5-6",
Fallbacks = new([new("claude-sonnet-5-5")]),
Betas = ["server-side-fallback-2026-07-01"],
```

**Comment 4: consider whether naming models is needed.** `claude-sonnet-5-6` is among the models for which `Fallbacks = new Default()` plus that beta is the recommended default. The others are `claude-fable-5-2`, `claude-fable-5-1`, `claude-opus-5-6`, `claude-opus-5-5`, `claude-opus-5` and `claude-sonnet-5-5`.

**Comment 5: don't resolve the build error by deleting the property.** Fallbacks are opt-in, so a request with no fallback configured simply stops when it is refused.